An operations administrator, Lucía, wants her team's assistant to report the clock on a server. The action needs no input at all, so her first draft lists a name and a short explanation and stops there. That draft is incomplete under the Model Context Protocol (MCP). In the 2026-07-28 schema, `inputSchema`, the JSON Schema for a tool's parameters, is a required field of every `Tool`, including one that takes nothing. Its root must be `type: "object"`, since tool arguments are always JSON objects. For a parameterless tool Lucía can write:

```json
{
  "name": "get_current_time",
  "description": "Returns the current server time",
  "inputSchema": {
    "type": "object",
    "additionalProperties": false
  }
}
```

The schema declares no `properties`, and `additionalProperties` is set to `false`. She keeps the field in place and does not invent a dummy argument to fill it.